Every quarter, Darnell re-runs a donor report for a wildlife charity. This time a figure for last spring differs from the one he presented earlier, and he has overwritten the old query and cannot say which data pull produced the first number.

Version control for analyses, as recommended by the `/validate-data` skill in Anthropic's Data Analyst plugin, covers this problem with four practices under its documentation standards for reproducibility:

- Save queries and code in version control (git) or a shared docs system.
- Note the date of the data snapshot used.
- If an analysis is re-run with updated data, document what changed and why.
- Link to prior versions of recurring analyses for trend comparison.

From now on, Darnell commits each quarter's query to git, writes down the snapshot date, explains any differences when he re-runs on newer data, and links the new report to the previous ones.